hookify and feature-dev are two official Claude Code plugins that each appear with one skill in the skills reference of the claude-automation-recommender skill, part of the claude-code-setup plugin. hookify provides writing-rules, which is best for creating hookify rules for automation. feature-dev provides a skill of the same name, feature-dev, which is an end-to-end feature development workflow.